**`header_names` on a telemetry destination**

`header_names` is an array of strings on the Claude API's `TelemetryDestination` object, which describes an OpenTelemetry endpoint that receives an organization's exported spans. It lists the names of the request headers registered for the destination, which the API sends with every delivery. The array holds names only. Header values are write-only, so no response from the API ever returns them.

```json
"header_names": [
  "authorization"
]
```